Once testing in the Claude Console shows that an agent works as expected, the next job is to use it from code. For Claude Managed Agents (beta, header `managed-agents-2026-04-01`) this is a two-step handoff. First the developer copies a pair of values from Console, and then the code references those values when it creates sessions. The values are the agent ID and the environment ID.